Suppose a team finishes setting up an MCP tunnel in Claude Enterprise and later notices that its domain is incorrect. The bad value persists because setup stored it, and the same would hold for an incorrect ID. Correction remains possible afterward in both cases. The part of the tunnel stack that did the storing is `setup`, and the fix is described under the title Wrong domain or ID.